Before a rollout, Samuel has been reading SSH configuration files on twelve servers to guess which ones Claude can connect to. A direct test is available.

Claude Desktop's SSH remote sessions need the `ecdh-sha2-nistp521` key exchange on the host and on any jump host. To check one, he runs this in a terminal on a device, with the name of the host or jump host:

```
ssh -S none -o KexAlgorithms=ecdh-sha2-nistp521 <host>
```

For a server whose port isn't 22, he adds `-p <port>`. If the output shows `no matching key exchange method found`, that server doesn't offer the method. Samuel then adds `ecdh-sha2-nistp521` to the server's `KexAlgorithms` setting and reloads the SSH server.